**`maxTurns` and `allowedTools` in Claude Agent SDK query options**

`maxTurns` and `allowedTools` are two fields of the `options` object passed to `query()`, the TypeScript function that runs an agent in the Claude Agent SDK. `maxTurns` sets the maximum number of conversation turns, and the SDK's Hello World example gives its default as 100. `allowedTools` is an array holding the names of the tools that the agent can use.

```typescript
const q = query({
  prompt: 'Your prompt here',
  options: {
    maxTurns: 100,
    allowedTools: ["Read", "Write", "Edit"]
  }
});
```